**I told Claude to cite every line, so can my code trust that it did?**

*My prompt to `claude-opus-5-6` lists the fields and asks for one cited "field: value" line each. It feels redundant to check.*

Keep the check. With citations enabled, the Claude API guarantees that the citations it returns are valid pointers into your documents. It does not guarantee that a prompted one-line-per-field extraction gives every field a value, or that every field gets a citation. The last parsing step is therefore to confirm both for each field. In Python, with `wanted` as your field names and `fields` mapping parsed names to their value and citations:

```python
incomplete = [
    name for name in wanted
    if not fields.get(name, {}).get("value")
    or not fields.get(name, {}).get("citations")
]
```

Anything in `incomplete` lacks a value or supporting evidence.